**If I type directly into a page in Claude's browser panel, does Claude see it?**

It depends on what you type. In the Claude Desktop built-in browser, Claude is designed not to see these when you type them into a page:

- Passwords in password fields
- Credit card information
- One-time codes
- Other information detected as sensitive, such as Social Security numbers

Detection won't catch everything, so other sensitive information you enter might reach Claude's context. One-time codes also have an exception: Claude does see a sign-in code that it finds in your connected apps. Don't enter information in the browser that you don't want Claude to see.